Marta, a freelance web developer, likes to keep her working files in folders she chose herself. She noticed that Claude Code keeps its auto memory, the directory Claude reads from and writes to, under `~/.claude/projects/<project>/memory/`, and she had been copying files out of it by hand.

The Claude Code setting `autoMemoryDirectory` ends the copying, because it stores auto memory wherever she points it. The value is a string holding either an absolute path or a path that starts with `~/`. In her user settings, `~/.claude/settings.json`, she writes:

```json
{
  "autoMemoryDirectory": "~/my-memory-dir"
}
```

Left unset, the key falls back to the per-project default location. It is accepted in any settings file, but from project or local settings it is honored only under the same workspace trust rule as hooks.